Silence from Claude during a spoken conversation has three things worth checking. Your plan's usage limits may be used up, because talking to Claude counts against them as regular use does. The internet connection may be unsteady. Leaving the spoken session and coming back in is also worth a try. These steps cover the case where Claude stops responding in voice mode on mobile, desktop, or the web.